**The host `bedrock.$AWS_REGION.amazonaws.com`**

`https://bedrock.$AWS_REGION.amazonaws.com` is the regional AWS host that receives the example request for Archive Agent, the beta endpoint that archives a Claude Managed Agents agent on Amazon Bedrock. `$AWS_REGION` is a shell variable for the AWS region. Adding the endpoint path produces the complete address:

```
https://bedrock.$AWS_REGION.amazonaws.com/anthropic/v1/agents/$AGENT_ID/archive
```

Here `$AGENT_ID` supplies the unique identifier of the agent to archive, and the method is POST.